Being too cautious with work the agents could be trusted to do was a mistake Shahboz Ibragimov of Anthropic's Japan team identified in his own setup. Knowledge base updates and edits to agent instructions began as manual chores for him, and delegating them caused no trouble. By October 2026 his Nakama agents on Claude Managed Agents recorded their own learnings, and a plain-English request was enough for the coordinator agent to revise the others' instructions. He summed up the lesson as "Give Claude more room, sooner."